Placement rules for mid-conversation system messages do not bind an effort-only message that stands alone. Under the Claude API beta `mid-conversation-output-config-2026-07-01`, a `role: "system"` message with `content: []` plus `output_config` is accepted anywhere in `messages`. It should still be appended after everything already sent and then kept in place. Beside a system message that has content, the exemption ends and both must follow the rules.

```json
"messages": [
  ...history,
  {"role": "system", "content": [], "output_config": {"effort": ...}}
]
```